The harness-integrity gate of `runner-scaffold.mjs`, the eval runner template in the Claude API skill, blocks an unapproved runner, so the very first run ends with exit code 2. One run with `--approve-harness` clears it. That run records a sha covering the runner itself, any lockfile beside the runner or in the directory it is run from, and `_state.json.harness_paths`. The flag belongs to the human user. An AI agent that built the eval does not pass it.